# Design Note: Estimating Priority Tier Headroom for Claude Sonnet 4.6

**Context.** A service calls `claude-sonnet-4-6` through the Claude Messages API under an existing Priority Tier commitment. Priority Tier is the legacy service tier that the API prioritizes over all other requests, and its capacity is set in input and output tokens per minute. The contract can be used through its end date, but commitments are no longer for sale.

**Weight the tokens.** Raw token totals misstate consumption, because Anthropic counts each token type at a rate reflecting its relative price. A token read from the cache costs 0.1 tokens of input capacity. A token written to the cache costs 1.25 with a 5-minute TTL (time to live) and 2.00 with a 1-hour TTL. Ordinary input and output tokens count one for one. Writing 2,000 tokens thus uses 2,500 of capacity at the shorter TTL and 4,000 at the longer, while reading 2,000 uses 200.

**Account for US-only inference.** Requests with `inference_geo: "us"` on Claude 4.6 and later models, Sonnet 4.6 included, draw 1.1 tokens per token for input and for output. The rate matches the 1.1x price of US-only inference on those models. An output of 1,000 tokens uses 1,100.

**Watch the response headers.** On `service_tier="auto"` requests, `anthropic-priority-input-tokens-remaining` and `anthropic-priority-output-tokens-remaining` report headroom, alongside the matching `-limit` and `-reset` headers. The service should track regular rate limits too, since Priority Tier requests consume them and are declined if they would exceed them.